On a Monday review, an account administrator named Felix notices that a customer's key is still listed for the US region, yet the region's status reads `suspended`. His first instinct is to ask the customer to check their Google Cloud KMS setup.

The status points elsewhere. In the Claude API's Google-managed data controls, a user profile's key and bucket settings for Claude on Google Cloud's Agent Platform, `suspended` under `cmek.status` concerns Anthropic's approval. Anthropic has withdrawn or paused its approval of customer-managed encryption keys for this profile, so the region does not apply the control. That differs from `failed`, where validation of the key stopped before it passed.

Felix records the region as not applying the control. He sees the status through the beta endpoint:

```http
GET /v1/user_profiles/{user_profile_id}/providers/google/data_controls
anthropic-beta: google-managed-data-controls-2026-09-01
```